Kenji develops an iPhone fitness app and wants Claude Code's sandboxed commands on macOS to use the iOS Simulator. He started typing simulator service names one by one and would prefer a pattern that covers the whole family.

The `sandbox.network.allowMachLookup` array, which names the XPC and Mach services the macOS sandbox may look up, supports a simple wildcard. A single trailing `*` matches a prefix, so this entry allows every service under `com.apple.CoreSimulator.`:

```json
{
  "sandbox": {
    "network": {
      "allowMachLookup": ["com.apple.CoreSimulator.*"]
    }
  }
}
```

The entry `"*"` on its own matches every service. Kenji chooses the prefix, because sandboxed commands can reach outside the sandbox to each allowed service and the sandbox doesn't confine what those services do for them.